When Claude clones your GitHub repository onto a cloud VM and works there, you aren't billed separately for the VM. What the work consumes is your plan's usage limits, the same ones that your other Claude and Claude Code activity counts toward. Starting three such tasks means three sessions, each counted against those limits. This is how usage is accounted for with Claude Code cloud sessions.